**`slack_workspace_id` in `sources.enabled` and `sources.environment_id`**

`slack_workspace_id` is a read-only string exposed by `sources.enabled.slack_workspace` and `sources.environment_id.slack_workspace` in the Terraform resource `anthropic_beta_claude_tag_slack_workspace`. It holds the workspace's identifier, which starts with `slws_`. The surrounding `sources` schema, part of the Anthropic Terraform provider, reports the settings level that `enabled` (whether Claude is on) and `environment_id` (where Claude's sessions run) come from, and `slack_workspace` is the workspace level.

```text
sources.enabled.slack_workspace.slack_workspace_id
sources.environment_id.slack_workspace.slack_workspace_id
```